**Where to find MCP auth, manifest and hardening references**

Building a Model Context Protocol (MCP) server for Claude raises detailed questions about how auth flows work, what constraints an iframe sandbox imposes, what schema a manifest follows, and how to harden the server's security. Reference files on each of those topics, along with widget templates, are included with the skills of MCP Server Dev, a plugin listed in the Claude plugin marketplace.